# Exercises: predict whether the reasoning survives the switch

Each exercise takes an unedited conversation on the Claude API, containing signed `thinking` blocks from one model, and sends the next request to another. Answer "kept" or "dropped". A kept result shows as `input_transformations` equal to `[]`. A dropped result is a downgrade, meaning a switch to a model that cannot read the blocks: the reason is `model_binding_mismatch`, and the status is 200 whether `prefix_mismatch_behavior` is `"error"` or `"drop_block"`.

1. Claude Opus 5 to Claude Opus 5.5
2. Claude Opus 5 to Claude Sonnet 5.5
3. Claude Fable 5.1 to Claude Opus 5.5
4. Claude Opus 5.5 to Claude Fable 5.2
5. Claude Opus 5.5 to Claude Opus 5
6. Claude Sonnet 5.5 to Claude Opus 5.5
7. Claude Mythos 5.1 to Claude Sonnet 5.5

**Solutions**

1. Kept. Claude Opus 5.5 reads Claude Opus 5, earlier Opus, Sonnet and Haiku models, Claude Sonnet 5.5 and Claude Haiku 5.5.
2. Dropped. Claude Sonnet 5.5 reads neither Claude Opus 5 nor Claude Opus 5.5.
3. Dropped. Claude Opus 5.5 reads no Claude Fable or Claude Mythos thinking.
4. Kept. The value `[]` was observed on the Claude API on 2026-11-25.
5. Dropped. The only other models that read Claude Opus 5.5's blocks are Claude Fable 5.1, Claude Mythos 5.1, Claude Fable 5.2, Claude Mythos 5.2, Claude Opus 5.6 and Claude Sonnet 5.6.
6. Kept. The value `[]` was observed on the Claude API on 2026-10-14.
7. Dropped. Claude Sonnet 5.5 is closed to every Claude Fable and Claude Mythos model's blocks, just as Claude Opus 5.5 is.

For comparison, blocks from Claude Opus 5 or Claude Fable 5 replayed to Claude Fable 5.1 give `[]`, while the reverse direction is a downgrade.